**One key, not the vault: how narrowly Anthropic's Azure access is granted**

The scope string in the Azure CLI grant for Claude's customer-managed encryption keys (CMEK) ends in `/keys/<your-key-name>`, placed after the vault's resource ID. That suffix puts the assignment on an individual key; the vault as a whole is not the target. The permission handed to Anthropic's service principal at that scope is passed through `--role`:

```bash
--role "Key Vault Crypto Service Encryption User"
```